**Troubleshooting: `notifications/tasks/created` Never Arrives (MCP SEP-1686)**

**Applies to:** clients built to SEP-1686 (Tasks), the Model Context Protocol (MCP) proposal created 2025-10-20 and preserved as a historical record of the experimental tasks feature in the `2025-11-25` specification.

**Symptom:** The client sent a task-augmented request, meaning a normal request carrying a client-generated task ID in its metadata, and no creation notification has appeared.

**Background:** Any server that creates a task is required to send `notifications/tasks/created` to announce that the task can be polled. The initial response does not carry task metadata. The earlier proposal #1391 suggested altering the response in that way, and SEP-1686 chose a notification instead. Silence therefore points to one of the causes below.

**The transport cannot carry notifications.** On sHTTP (streamable HTTP), delivery depends on SSE (Server-Sent Events) streams. If either the client or the server lacks SSE stream support, the notification cannot be delivered. The client may then poll `tasks/get` proactively, lengthening the gap between attempts with exponential backoff. This behavior is nonstandard, and the attempts are unnecessary if the server turns out not to support tasks.

**The notification was lost.** A degraded connection can drop it in transit. Implement a reasonable timeout, then fall back to the response of the original request.

**The server does not support tasks for this request type.** It ignores the task metadata and answers through the normal request/response flow.

**The response is missing too.** If the request timed out or the connection dropped before any response, reconnect and resend with the same task ID. The retry cannot create a second task, because the server validates ID uniqueness. An error reporting a duplicate ID confirms that the earlier attempt created the task.